**Q: I'm new to building MCP servers and keep going back and forth. When should something be a resource, and when should it be a tool?**

The Python guide in Anthropic's mcp-builder skill (anthropics/skills repository) draws the line by how complex the access is. Resources are useful for static or semi-static data that doesn't require complex parameters. They are reached through URI templates, which are address patterns with variables, such as `file://documents/{name}` or `config://settings/{key}`. Tools are for complex operations that involve validation and business logic.

In FastMCP, the high-level framework in the official MCP Python SDK, a resource is registered with `@mcp.resource` and a tool with `@mcp.tool`. Fetching a document by its name fits a resource. A user search with a validated query, a result limit and a pagination offset fits a tool.